Hana leads a team that revises its research agent every few weeks. When a past report looks odd, she digs through chat history to learn which prompt and model produced it.

Her cleanup job already receives that information. Archive Session, the Claude Managed Agents beta endpoint at `POST /v1/sessions/{session_id}/archive`, returns a session whose `agent` object contains the agent's configuration: `id` (prefixed `agent_`), `name`, `description`, `execution_identity`, `mcp_servers`, `model`, `multiagent`, `skills`, `system`, `tools`, `type` and `version`. The nested `model` object holds `id`, `effort`, `inference_geo` and `speed`, as in the example response:

```json
"model": {
  "id": "claude-opus-5-5",
  "effort": {
    "type": "low"
  },
  "inference_geo": "inference_geo",
  "speed": "standard"
}
```

Hana can save `agent.version`, `agent.system` and `agent.model.id` from each response beside the finished report.